`srt proxy`, the standalone HTTP proxy of the Anthropic Sandbox Runtime (srt), works with descriptors supplied by its host. It accepts connections on a listening socket that the host hands in, and it terminates every CONNECT request in-process. A request is forwarded only when a separate process, called the decider, allows it. The proxy reaches that decider over another inherited descriptor, distinct from the listening socket.